**Getting a cloud provider's key or base URL into a WSL or SSH session**

A base URL or cloud provider key that exists only in the local computer's environment may not reach a Code session that Claude Desktop runs over SSH or in WSL. Text values of that kind mostly need to be saved under Environment variables, whereas numbers, on/off values and most settings continue to carry over. The rule arrived on 2026-10-27 with v4.29.0 and concerns variables named `ANTHROPIC_*`, `CLAUDE_*` and `DISABLE_*`.